# Input cost over the life of a repeated prompt

An application that sends the same long system prompt on many Claude API requests has two tools for its input spending. Token counting predicts the cost, and prompt caching lowers it.

**Prediction.** In the Python SDK, `client.messages.count_tokens(...)` accepts a planned request's `model`, `messages` and `system`, and its result exposes `input_tokens`.

```python
count_response = client.messages.count_tokens(
    model="claude-opus-5-6",
    messages=messages,
    system=large_document_text,
)
estimated_input_cost = count_response.input_tokens * 0.000004
```

At $4 per 1M input tokens, one `claude-opus-5-6` input token costs $0.000004, so a count of 15,000 yields $0.06. A different model has a different price and needs its own multiplier. Output tokens are outside the figure altogether.

**Reduction.** Prompt caching lets later requests reuse context that an earlier request already sent. Its simplest variant is automatic caching: one top-level argument, after which the last cacheable block is cached.

```python
response = client.messages.create(
    model="claude-opus-5-6",
    max_tokens=16000,
    cache_control={"type": "ephemeral"},
    system=large_document_text,
    messages=messages,
)
```

**How the two fit together.** The opening request receives no discount. From then on, requests that repeat the context pay less, but the lower rate reaches only the cached portion, and whatever lies outside it is not reduced. The price of a cache read varies from model to model, so a forecast of the saving must use the rate for the model actually called. A prompt that is sent once and never repeated gains nothing from caching.